**Can I just type my key's short name into Claude when adding it for CMEK?**

No. Adding a Google Cloud KMS key in Claude for customer-managed encryption keys (CMEK) takes the key's full resource name, which spells out the project, location, key ring and key:

```text
projects/<your-project-id>/locations/<region>/keyRings/<your-keyring-name>/cryptoKeys/<your-key-name>
```

You don't have to assemble it by hand. In the Google Cloud console, go to the key ring details page, open the key's **Actions** menu, and click **Copy resource name**. From a terminal, the gcloud CLI prints the same value:

```bash
gcloud kms keys describe <your-key-name> \
  --project=<your-project-id> \
  --location=<region> \
  --keyring=<your-keyring-name> \
  --format="value(name)"
```